When the same job keeps recurring across Claude Code tasks, Anthropic's AI-native SDLC playbook (August 21, 2026) advises packaging it once so that everyone on the team can use it. The package is a markdown file stating three things: what the helper is called, when it should be used, and which tools it is allowed to touch. Committing that file to git is what makes it shared. Such a helper is called a subagent, and its file belongs in `.claude/agents/`, as with the playbook's example `.claude/agents/verifier.md`.